**How Claude for Manufacturing onboarding checks ERP record types**

The `onboarding` skill of the Claude for Manufacturing plugin instructs Claude to check only the ERP record types that the plugin uses, saying for each one whether it is **present or absent** and listing its custom fields. Pulling the full metadata catalogue is ruled out, because on a real account it runs past 100k characters and hundreds of custom record types. When a query fails with a SuiteScript error, the instruction is to report that error together with the query that caused it and to mark the record type **not checked**, never absent.